Staff at a chain of bakeries ask a tablet assistant about ingredient substitutions. At the rural branch, the screen stays blank noticeably longer before Claude's reply starts. The developer needs a name for that gap and a list of suspects.

The metric is TTFT, short for time to first token. It measures how long a language model takes, after receiving a prompt, to generate the first token of its output, a token being the smallest unit of text that the model works with. Four factors can influence it: model size, hardware capabilities, network conditions, and the complexity of the prompt. The developer can work through them by comparison. If every branch uses the same Claude model and similar prompts, the rural network is worth checking first. If that branch's prompts are more complex, they are a suspect too. A lower TTFT means that the response begins sooner.